**`app.callServerTool` in MCP app widgets**

`app.callServerTool({ name, arguments })` lets an MCP app widget call a tool on its MCP server directly, bypassing Claude, and it returns the tool result. It belongs to the `App` class of `@modelcontextprotocol/ext-apps`. Anthropic's `build-mcp-app` skill, in the `mcp-server-dev` plugin, suggests it for data fetches that don't need Claude's reasoning, listing pagination, detail lookups and refreshes.

```js
const result = await app.callServerTool({
  name: "fetch_order_details",
  arguments: { orderId: "1234" },
});
```